The first attempt to pull organization activity for a moving company's quote assistant, which runs on Claude Platform on AWS, ends with status 400 and this message:

```
Compliance API is not enabled for this organization
```

The developer starts rechecking her signing code, but the error points elsewhere. It means that the Compliance API, which serves the Activity Feed at `/v1/compliance/activities`, is off. The fix takes three steps:

1. In the Claude Console, open the Compliance page at platform.claude.com/data-controls/compliance and turn on the **Compliance API** toggle.
2. Wait about 1 minute.
3. Send the Activity Feed request again.

The IAM principal that flips the toggle needs the `aws-external-anthropic:UpdateComplianceSettings` action on `Resource: "*"`. A list in the response, even an empty one, confirms that the Compliance API is now on.